The schema of `anthropic_beta_claude_tag_slack_workspace`, a data source in the Anthropic Terraform provider, has two parts. Its optional arguments are `betas`, `find_one_by`, `id` and `include_inherited`. Its read-only attributes are `created_at`, `settings`, `slack`, `sources` and `updated_at`. A configuration sets the arguments and reads the attributes, as this example does with `created_at`.

```hcl
data "anthropic_beta_claude_tag_slack_workspace" "main" {
  id = var.workspace_id
}

output "set_up" {
  value = data.anthropic_beta_claude_tag_slack_workspace.main.created_at
}
```